**Q: Going by the name, I assume `aia-generation` in the ai-governance-legal plugin just hands me a blank assessment form. Is that right?**

No, it runs the assessment. AIA stands for AI impact assessment, and this command from the anthropics/claude-for-legal repository produces a structured one that includes a regulatory classification and recommended conditions:

```
/ai-governance-legal:aia-generation
```

The example given in the plugin's cold-start-interview skill is a high-risk use case that needs a structured AIA. The plugin's README describes every output as a draft for attorney review, so a lawyer still reviews, verifies and decides on what the assessment recommends.